An e-commerce operations specialist is automating a supplier's website whose category list appears only when the pointer rests on a menu heading. She needs her agent to place the pointer there without pressing anything. The browser-use-demo in the anthropics/claude-quickstarts GitHub repository has an action for this: `hover`, added to its browser tool in `browser_use_demo/tools/browser.py` on 12/19/25.

The `hover` action moves the mouse cursor without clicking. It is built on the `mouse.move()` API of Playwright, which the demo uses for browser automation with Claude. The demo's changelog describes it as useful for revealing tooltips, revealing dropdown menus, or triggering hover states, the changes a page makes while the cursor is over an element. For the supplier's site, `hover` over the heading is the action suited to opening that menu.